# Questions about warming and refreshing Claude prompt cache entries

**What happens when a Messages API request sets `max_tokens: 0`?**
The Claude API treats it as cache pre-warming, meaning it stores a prompt prefix before users need it. The prompt is read into the model, an entry is written at any `cache_control` breakpoint, and the call returns at once without generating text. You receive an empty `content` array, `stop_reason: "max_tokens"` and complete `usage` figures.

**Is a warm-up free, since nothing is generated?**
Only the output side is: zero output tokens are billed. An uncached prefix still triggers the ordinary cache write charge. Read `usage.cache_creation_input_tokens` to see whether the call wrote anything.

**Can automatic caching do the warming?**
No. Automatic caching, enabled by one top-level `cache_control` field, selects the last block as its breakpoint, and a warm-up request ends with a placeholder user message such as `"warmup"`. Place an explicit breakpoint on the shared content:

```json
"system": [
  {
    "type": "text",
    "text": "You are an expert software engineer...",
    "cache_control": {"type": "ephemeral"}
  }
]
```

**Once warm, does a busy system prompt need the 1-hour cache?**
If it is sent more often than every 5 minutes, keep the default 5-minute cache. Regular use refreshes the entry with no additional charge, whereas the 1-hour duration costs more.

**Does sending `"ttl": "1h"` extend an entry that was written with a 5-minute TTL?**
A request that reads such an entry restarts the 5-minute lifetime it already had. The `"ttl": "1h"` setting on the newer request does not change that result.